The skill mastodon-community-reply-drafts belongs to the Mastodon Posts Skills - Automations.app plugin in the Claude marketplace. Its listed job is to prepare respectful, useful reply drafts for Mastodon conversations that the user provides. In doing so it preserves the context of the conversation, avoids unsolicited promotion and protects the privacy of the participants.